Aisha organises rehearsals for an amateur choir through a web page with a Zoom meeting built in. The singers want sharper video, a grid that shows many faces at once, and a way to hide their living rooms behind a picture. The volunteer who built the page cannot find out why none of these work.

All three requests share one prerequisite. The zoom-meeting-sdk-web skill in the partner-built Zoom plugin, from Anthropic's knowledge-work-plugins repository, states that SharedArrayBuffer is required for the HD features of the Zoom Meeting SDK for Web: 720p/1080p video, gallery view (25 videos), and virtual backgrounds. It lists missing SharedArrayBuffer headers as a common failure point when higher-end meeting features are expected.

The volunteer's next step is to check those headers. The skill's file `concepts/sharedarraybuffer.md` covers the HD video requirements and the COOP/COEP headers involved.